`SKILL.md` is the main instruction file of an Agent Skill on Claude Platform, and its body stays on the filesystem until it is needed. The trigger is a match between the user's request and the Skill's description. At that point Claude reads the file with bash, and the body enters the context window no earlier than that read. For a custom Skill named `pdf-processing`, the call looks like this:

```
bash: cat pdf-processing/SKILL.md
```